**Q: I assume Common Room's account-research skill loads my own company's profile before every lookup. Is that how it works?**

No. The account-research skill in the Common Room plugin tells Claude to load "company context" only when a step uses it, meaning fit, ICP or positioning, and to skip it for plain lookups. Company context means what your company sells and who it sells to, which is your ideal customer profile (ICP).

When it is needed, the first place to look is `Me.company`, which gives your company's name, domains and a summary. If that is empty, Claude is instructed to look your company up as an Organization, then search the web. If neither helps, it asks you, once per session.